At a logistics firm, Hana built a Model Context Protocol (MCP) server in front of a shipment-tracking API. To save time, her server takes whatever token a caller presents and hands it straight on to the tracking API, letting that API decide whether the token is good.

This shortcut is called token passthrough, and MCP explicitly forbids it. The fitting control is token audience validation: under the MCP authorization specification, version 2026-07-28, an MCP server MUST validate that every token presented to it was specifically issued for its use. A token's audience is the service it was meant for, so a token issued for some other service does not pass this check.

Hana removes the forwarding step and makes her server confirm for itself that it is the intended recipient of each incoming token before serving the request.